**What repair options exist once the setup step of a Claude Enterprise MCP tunnel has already run? I may have left a stray CA behind while experimenting.**

Setup repairs come in two forms: running setup again, or revoking a certificate authority (CA) that is unused. A leftover CA from your experiments falls under the second, as long as it really is unused.

For context, an MCP tunnel gives claude.ai a path to a private Model Context Protocol (MCP) server, and `setup` is the install's component for certificates. It creates the proxy's server certificate and the CA that signs it, then adds the CA to the tunnel with a setup token so that Anthropic can verify the certificate. Unless you use your own certificates, `setup` relies on the tunnel certificate API, which is in beta.